A photo of a whiteboard plus a typed question is a valid combination to send to this model, and the reply comes back as text, its only listed output type. If the question touches on events after January 2026, note that this month is where the training data ends. It is also the reliable knowledge cutoff, the point through which knowledge is most extensive and reliable. These are the input, output, and cutoff specifications of Claude Sonnet 5.